Every Friday, a developer at a bicycle-repair marketplace copies a few production requests into the browser to try new prompt wording by hand. The company's API traffic is under an agreement that keeps Anthropic from storing prompts, and he assumes the browser experiments inherit it.

They do not. The agreement is legacy zero data retention (Legacy ZDR), under which prompts and responses are not stored at rest after the API response is returned, except where needed to comply with law or combat misuse. Legacy ZDR excludes any usage in the Claude Console, and playground is part of that exclusion. It does apply to the Claude Messages API and Token Counting API for eligible features. To run the same experiments within the arrangement, he can send them from a back-end script to `/v1/messages`, using only features that Anthropic's feature eligibility table marks as eligible.